After finishing a workshop, a freelance web developer wants the cloud resources removed and is about to ask his coding agent to delete them one by one. Anthropic's "Ship Your First Managed Agent" workshop, which teaches Claude Managed Agents, has a script for this. Its `AGENTS.md` tells the coding agent not to delete or archive anything through the API itself, because this command does that safely:

```
python cleanup.py
```

The script is one of the workshop's fixed files, so the coding agent leaves it unedited.

The same notes cover the API key. The coding agent must never print, log or paste it, and must never put it in a prompt, an event or a resource.